Detection of a date-window mismatch (Class 7) in the Claude for Manufacturing data-consolidate skill happens before the join: the skill compares the coverage window of each input, meaning the range of dates it spans. Any activity record dated outside the intersection of those windows belongs to Class 7 and to no other class. Open commitments and reference history follow different windowing and are never placed in Class 7 merely for falling outside the window. The per-entity rules are kept in `join-keys.md`, under the heading "Date windows by entity".